Tomasz, a developer at a game studio, listed a translation agent as a helper for his Claude Managed Agents agent. He assumed the same helper would also be listed for the agent's workflow runs, and it was not.

The `anthropic_beta_agent` resource of the Anthropic Terraform provider keeps two lists under `multiagent.multiagent_20261001`. `subagents.enabled.predefined_agents` names agents that the agent can spawn as session threads. `workflows.enabled.predefined_agents` names agents that a workflow run's plan can use. The lists are separate, and an agent in one is not added to the other. Tomasz needs the translator in both places, so he writes it twice:

```terraform
multiagent = {
  multiagent_20261001 = {
    subagents = {
      enabled = { predefined_agents = [{ agent = { id = anthropic_beta_agent.translator.id } }] }
    }
    workflows = {
      enabled = { predefined_agents = [{ agent = { id = anthropic_beta_agent.translator.id } }] }
    }
  }
}
```